**Why clicks ran without anyone being asked**

A desktop agent that clicks freely with no human prompt is behaving as designed if it uses the beta SDK computer toolset for Claude in Python or TypeScript. Implementing a tool in your desktop driver is enough to make it active, because computer tools start out on. The SDK contains no approval dialog, so a driver with no approval function executes whatever call arrives. Human review happens only if you write it into a function and pass that function as `confirm`.